**Q: The Claude for Government portal warned me my session was ending, but this time there was no button to extend it. Last time there was. What do I do?**

Save your changes now. The web portal warns you before a browser session expires so you don't lose unsaved work, and the warning takes two forms. When the idle timeout (the inactivity limit) is near, it offers **Stay signed in**, which lets you keep working. When the maximum session length set by your agency or organization is near, the warning has no such button, so save before the session ends. After it ends, select **Reload** and sign in, and you return to the page you were on.